A renamed workspace shows up in the Compliance API activity feed from Anthropic (`GET /v1/compliance/activities`) as an update labelled `name`, and a color change as `display_color`. The other labels are `allowed_inference_geos` and `default_inference_geo`, `external_key_config_id`, `inference_data_retention`, `tag_count`, the four limits `max_api_key_age_hours`, `max_api_keys`, `max_members` and `max_oauth_apps`, and `unspecified`. Whichever label applies, it is the `type` of an entry in the `updates` array of a `platform_workspace_updated` activity.